Dana runs internal tooling at a logistics company. A ticket lands on her desk containing only an identifier for someone in the company's Anthropic organization, and she needs to know who that person is. Her first idea is to message every team lead and ask whether they recognize the string.

The Claude API has an endpoint made for this lookup. Get User retrieves one member of the organization when given that member's user ID. The request is an HTTP GET to `/v1/organizations/users/{user_id}`, with the ID placed at the end of the path:

```bash
curl https://api.anthropic.com/v1/organizations/users/$USER_ID \
    -H 'anthropic-version: 2026-10-21' \
    -H "Authorization: Bearer $ANTHROPIC_API_KEY"
```

Dana sets `USER_ID` to the identifier from the ticket and runs the command. Because Get User targets a single member, the reply describes exactly the person she was asked about, and the round of messages to team leads is unnecessary.